If an agent should have only `bash`, `read` and `write`, there is no need to disable the other five built-in tools one at a time. Switch the whole toolset off as a starting point, then list the three wanted tools in `configs`, since those entries take precedence. In Claude Managed Agents (beta), the starting point for all tools is the `default_config` object.

```json
{
  "type": "agent_toolset_20260401",
  "default_config": { "enabled": false },
  "configs": [
    { "name": "bash", "enabled": true },
    { "name": "read", "enabled": true },
    { "name": "write", "enabled": true }
  ]
}
```